The published system prompt for Claude Fable 5 is the prompt that this model uses in two settings: on claude.ai and in the Claude apps. Anthropic makes it readable through the Claude Platform release notes. Its description is tied to those products, so it should be read as the prompt behind Claude Fable 5 in claude.ai and the Claude apps. Claude Fable 5 was released June 9, 2026, and is now a legacy model, with Claude Fable 5.2 as the current Fable model.